While refactoring a speechwriting assistant for wedding guests, a developer swaps one way of receiving Claude's text live for another and is unsure where `await` now goes.

The Anthropic TypeScript SDK has two streaming calls, and they differ on this point. With `stream: true`, the call itself is awaited, and the result is an async iterable of events:

```typescript
const stream = await client.messages.create({
  max_tokens: 1024,
  messages: [{ role: "user", content: "Draft a best-man toast." }],
  model: "claude-opus-5-6",
  stream: true
});
```

The streaming helper `client.messages.stream()` is not awaited. A handler is chained onto it with `.on("text", ...)`, and the `await` moves to `finalMessage()`, which gives the accumulated message:

```typescript
const stream = client.messages
  .stream({
    model: "claude-opus-5-6",
    max_tokens: 1024,
    messages: [{ role: "user", content: "Draft a best-man toast." }]
  })
  .on("text", (text) => {
    console.log(text);
  });

const message = await stream.finalMessage();
```

Since the assistant shows the toast live and saves it afterward, the helper form covers both jobs.